**Which purchase agreement dates does the integration-management tracker hold, and who is responsible for the earn-out?**

The integration-management skill in the corporate-legal plugin (Anthropic's anthropics/claude-for-legal repository) keeps a `pa_dates` block in `integration-tracker.yaml`, where PA stands for purchase agreement. It records the Required Consents deadline extracted from the PA, the date rep survival expires, the escrow release date (which can be null), and earn-out milestones, each with a description, a measurement date and a payment date. Finance always owns earn-out milestones; legal only tracks the date.

```yaml
pa_dates:
  required_consents_deadline: "[YYYY-MM-DD — extract from PA]"
  rep_survival_expires: "[YYYY-MM-DD]"
  escrow_release: "[YYYY-MM-DD or null]"
  earnout_milestones:
    - description: "[milestone]"
      measurement_date: "[YYYY-MM-DD]"
      payment_date: "[YYYY-MM-DD]"
      owner: "finance"   # always finance — legal tracks date only
```